Readers of a true-crime explainer site rate each generated answer, and the ratings table stamps every row with the model name from the request, `claude-fable-5-2`. Since a backup model was added for declined questions, the stamp is sometimes wrong, and a few rows hold no usable answer.

Two fields in the Claude API response fix this. With the beta `fallbacks` parameter, which re-runs a request declined by Claude Fable 5.2 on another model such as `claude-opus-4-8`, the response's `model` field names the model that produced the message. The fallback model can itself refuse, and a `stop_reason` of `"refusal"` on the final response means the whole chain refused.

```bash
model=$(echo "$response" | jq -r '.model')
stop_reason=$(echo "$response" | jq -r '.stop_reason')
```

The site should store `$model` in the row and keep responses with `stop_reason` equal to `refusal` out of the ratings.